**Worked Example: Reading `talent-scan` for One Role**

Suppose a team is working with the chief of staff agent example from Anthropic's `anthropics/claude-cookbooks` repository and wants a market scan for backend engineers. The agent's `talent-scan` command sets out what such a request involves.

**Step 1: delegation.** The command's prompt starts with this line:

```
Use the recruiter subagent to perform a talent market scan for: $ARGUMENTS
```

`$ARGUMENTS` is a placeholder for the subject of the scan, which in this case is backend engineers. The line hands the task to the recruiter subagent, a helper agent assigned to carry out the scan.

**Step 2: analysis.** The prompt then tells Claude to analyze and report on six numbered items. Applied to backend engineers, they cover:

1. how available such talent is in the target markets;
2. which salary ranges are competitive;
3. what skills and experience levels are required;
4. the estimated time to hire;
5. which sourcing channels are recommended;
6. top candidate profiles.

The sixth item is conditional. The command writes it as "Top candidate profiles (if using GitHub)", so profiles are requested only when GitHub is being used. If the team's scan does not use GitHub, the first five items still apply.

**Step 3: recommendations.** Finally, the command asks Claude for specific recommendations on four decisions. For the backend opening, these are the mix of senior versus junior hires, a remote versus in-office strategy, the compensation packages, and optimizations to the interview process.